**Where do documents live when Claude works with PaperOffice? Any certifications?**

PaperOffice gives two storage options in its Claude marketplace listing. Documents are kept either in PaperOffice's own EU data center or on the customer's own NAS (network-attached storage) or server, an arrangement the company abbreviates as BYOS. On certifications, PaperOffice states that it holds ISO 27001 and SOC 2 Type II. These are PaperOffice's own statements about its service. The company also says that documents stay in PaperOffice and that Claude works on them in place.